**Default value of `output_config.effort`**

`output_config.effort` set to the model's own default is equivalent, on the Claude API, to leaving the field out. A request that states the default and a request that omits it are treated the same, so going from one to the other causes no prompt cache invalidation. Only an actual change of the top-level effort level invalidates the messages cache, in the same way that changing thinking parameters does.